**I deduplicate Managed Agents stream events by ID. Each preview delta has a unique one, right?**

No. In Claude Managed Agents, the live preview events `event_start` and `event_delta` have no `id` of their own and no `processed_at`. The only identifier they carry belongs to the event being previewed, and it shows up in three places with one identical value:

- `event.id` inside the `event_start`
- `event_id` on every `event_delta`
- `id` on the buffered event that concludes the preview

Deduplicating on that value would discard every delta after the first, and could discard the final `agent.message` too. Send preview events around your dedup step, and use the shared identifier for what it supports: grouping deltas and matching them to the buffered message.